**Q: I've heard the product-legal plugin makes every team adopt its 7-category launch review framework. We already have our own checklist, so will it get replaced?**

It won't be replaced. The cold-start-interview skill of the product-legal plugin, in Anthropic's claude-for-legal repository, tells Claude to use the company's own categories when it fills in the Review framework part of the practice profile, the plugin's configuration file. Those categories come from the interview and from the seed documents, which are your past launch reviews. Each entry notes what you check and what triggers escalation.

The 7-category framework belongs to the plugin's launch-review skill, and Claude is told to offer it if the company has no categories of its own.